Clicking through prompts quickly is a habit for the developer at a regional water authority, a government agency whose staff use a Claude tool to summarize reservoir inspection reports. The next screen in Anthropic's application site asks her to verify the agency as though it were a business.

This is the moment to stop. She is in the Verification Portal, Anthropic's site for applying to programs, filling in the Enterprise Frontier Safeguards (EFS, in beta) application, and the prompt is a business check. When the portal asks a government agency for a business check, the agency should get advice before starting it. She leaves the check unstarted and asks the authority's Anthropic account team, or contacts Anthropic support at https://support.claude.com/en/articles/9015913-how-to-get-support.